**I've worked with AI in quite different ways over the years. Does the AI Fluency Framework expect a separate skill set for each style of interaction?**

One set of skills covers them all. The AI Fluency Framework, taught in the Claude Academy course "AI Fluency: Framework and Foundations", names three major ways of interacting with AI: Automation, Augmentation, and Agency. Its four core competencies, the 4Ds, apply across every one of the three.

Whichever mode you are in, you still decide what to do with AI versus independently (Delegation), communicate effectively with it (Description), evaluate its outputs and behaviors (Discernment), and make sure the collaboration is responsible (Diligence).